**Q: My claude.ai connectors keep showing up in Claude Code, and I never added them there. How do I make that stop?**

Claude Code fetches your claude.ai MCP connectors itself because the Boolean setting `disableClaudeAiConnectors` defaults to `false`. Set it to `true` in any settings file, whether user, project, local or managed:

```json
{
  "disableClaudeAiConnectors": true
}
```

That turns off the connectors that Claude Code fetches on its own. Servers you pass explicitly with the `--mcp-config` flag are unaffected. If you only want to block some connectors rather than all of them, list those in `deniedMcpServers` instead.